Kwame's catering company keeps losing office-lunch contracts, and he suspects a rival has changed something. He wants to understand the landscape before chasing new accounts.

Step 1 of the grow-pipeline skill in Anthropic's Small Business plugin is a market read done inline through web research. It is scoped to what informs targeting and is not a full weekly brief. It scans public sources on competitors and the market: sites and pricing, ad and social activity, job postings, and press. It also takes in the competitor watchlist if one exists, and win-loss data from HubSpot when connected, which the skill calls the sharpest signal available and notes is not public.

Kwame gets back what changed in the market, which competitors show up in lost deals, and where demand is moving. Observed facts and inferences are always labeled separately.